Zoom webhook events, such as `meeting.started` and `meeting.ended`, have no retention period in the data retention table of the Zoom plugin's Minutes Calculation for Billing guide (repository anthropics/knowledge-work-plugins). Where the Session Quality API and Reports API rows give a number of days or months, the webhook row reads "Store your own". Developers are the ones who keep the event data.